### Zero, one or two: counting replies to a custom tool call

A Claude Managed Agents client may owe the session no event, a single event or a pair of events for a custom tool call. Nothing is owed when the server has already denied the call and answered it. One event suffices in two cases: a `user.custom_tool_result` for a call cleared to run, or a `user.tool_confirmation` with `"deny"` when approval was requested and refused. Approval requested and granted takes a `user.tool_confirmation` followed by a `user.custom_tool_result`. Python code tells these cases apart by reading `event.evaluated_permission` on the `agent.custom_tool_use` event.